`userPluginMarketplacesEnabled` and `userPluginUploadsEnabled` are Claude Desktop keys you can set in the `desktop` block of a Claude apps gateway policy in `gateway.yaml`. Each has two version requirements: Claude Code v2.1.260 or later on the gateway server, and Claude Desktop 1.37937.0 or later on members' machines. Update the desktop app before relying on either key. For other keys, Claude Desktop's managed configuration reference gives the release that first reads each one.